# Glossary: Terms for Linking a Cloud Account to an Anthropic Organization

**Program.** An Anthropic offering that organizations request and are approved for. The Cyber Verification Program, one of the programs that give approved organizations more access, is an example.

**Linked cloud account.** A cloud account that you have proved you administer, so that your organization's programs can apply in it. Three kinds qualify: an AWS account, a Google Cloud project, and an Azure subscription. The link exists because approval alone leaves a gap. A security team can be approved for the Cyber Verification Program and call Claude from its own AWS account, yet Anthropic has no way to recognize that account as the organization's until it is linked.

**Verification Portal.** The place where organizations request Anthropic's programs. Linking starts here too: you supply the ID of the account, project, or subscription, and the portal afterward checks the outcome of the setup.

**Setup.** A short procedure run inside your cloud. It works as proof of ownership because nobody but an administrator of the account is able to run it.

**Verification access.** The read access to your cloud that you grant Anthropic while linking. Its scope is different on each cloud, and you are free to remove it later.

**"Account limit reached".** The portal's message once you have used up your links. By default you can link 10 accounts on each cloud, and organizations that are linked together in the portal draw from one shared allowance. A separate rule applies to each individual account: it can be linked to only one organization at a time.